# Letter to a new admin: find out which agreements we hold

Dear Tomasz,

Before you touch Enterprise Frontier Safeguards (EFS, in beta) on Claude Models on Google Cloud (Anthropic managed), learn whether the company has a Business Associate Agreement (BAA) with Anthropic, a Legacy Zero Data Retention (ZDR) arrangement, both, or neither. The answer changes three steps.

The first is access. Anthropic grants EFS only when the terms are accepted and it has a record that the organization doesn't process protected health information (PHI). That record closes off HIPAA readiness for the organization. With both a BAA and Legacy ZDR, make no PHI-free confirmation for the current organization, in the Verification Portal or by way of the account team. Set up EFS in a new organization.

The second is creating the workspace. EFS calls for a new one from the Workspaces page (platform.claude.com/settings/workspaces) regardless of how many exist, and the Default Workspace can't use EFS. If the **Enterprise Frontier Safeguards** card is selectable as you create it, choose the card, your bucket under both storage settings, and your key if you use one. If it isn't selectable, an organization without Legacy ZDR creates the workspace, makes those choices on the Data retention page, and saves once at the end. An organization with Legacy ZDR holds off on creating it, confirms whether the bucket passed **Test setup**, and contacts the Anthropic account team if it passed. The same test and contact apply when the card can't be selected on the Data retention page.

The third is an extra checkbox. Where an organization already has EFS access and has both agreements, the Claude Console presents a required checkbox about PHI whenever EFS is turned on for a workspace.

Regards,
Ingrid